A travel-itinerary builder tests what happens when it tries to charge a customer who never finished signing up, using the wrong key as well. The refusal carries a code that the test didn't expect.

Linked billing on Claude Platform OAuth (in beta) has two related `403` codes. `user_profile_billing_not_authorized` means that no connection lets the request bill the user profile it names. A connection is the record tying a customer's Claude organization to one of the app's user profiles. The response doesn't give the reason.

When a request fits causes of both that code and `user_profile_not_billable`, the Claude API can return either one. A wrong credential for a customer who also isn't linked is such a case. The builder should handle both codes together, and when one code's causes don't explain a refusal, check the other's.